**A typed keyword that gets ignored**

Engineers at Sunita's company chat with an agent through a web front end she built on the TypeScript Agent SDK. One reports that including the word `ultracode` in a prompt has no special effect, although the rest of the request gets answered.

Her front end forwards the typed text as a user message but never states where it came from. An application that forwards what the user typed should set the message's `origin`, the provenance field on `SDKUserMessage`, explicitly:

```typescript
origin: { kind: "human" }
```

Without that `origin`, Claude still reads the message as the user's, which explains why ordinary requests worked. Checks that require a human-typed prompt are stricter, and they don't accept the message. The `ultracode` workflow keyword is one such check. Sunita adds the field to every message that holds direct input from the end user, and leaves it off text the user didn't write.